The IDs of the agent, environment and vault that the Sentry autofix quickstart (anthropics/claude-quickstarts) uses are read from `claude-lock.json`. They get there through this command, which creates the Managed Agents resources or updates existing ones:

```bash
ant apply --yes agents/issue-fixer
```

A Sentry login follows whenever the vault lacks a credential for `https://mcp.sentry.dev/mcp`; since the first run pauses for browser consent, it needs a long timeout or the user's own terminal. Both steps are driven by `./agents/setup.sh`, run after `ant auth login` and `npm install`.